A security reviewer named Tomasz is asked to approve permissions for a CI job that scans code using models on Google Cloud. The ticket proposes `roles/aiplatform.user`, copied from a general setup guide.

For the Claude Security Plugin's GitHub Action, the plugin's CI guide says not to use that role, because it can also run code in the project. The service account instead gets a custom role, `claudeSecurityPredict`, with the single permission `aiplatform.endpoints.predict`:

```bash
gcloud iam roles create claudeSecurityPredict --project=PROJECT_ID \
  --title="Claude Security plugin" --permissions=aiplatform.endpoints.predict --stage=GA
gcloud projects add-iam-policy-binding PROJECT_ID \
  --member="serviceAccount:SERVICE_ACCOUNT_EMAIL" \
  --role="projects/PROJECT_ID/roles/claudeSecurityPredict"
```

The first command creates the role, and the second binds it to the service account. Tomasz has one more check before approving: the organization policy constraint `constraints/vertexai.allowedPartnerModelFeatures` must not allow `web_search` for the project.